**Q: My understanding is that component CSS in the small-business plugin's pages should never contain a hex color directly. Have I got that right?**

You have. Under the house artifact style in Anthropic's small-business plugin, described in `small-business/shared/artifact-style.md`, every component reads its colors from the tokens, which are shared CSS variables, and never from a literal hex value in a component rule. The status tags show the pattern:

```css
.status--good { background: var(--good-soft); color: var(--good); }
.status--warn { background: var(--warn-soft); color: var(--warn); }
.status--critical { background: var(--critical-soft); color: var(--critical); }
```

The purpose is a single override point. When the business's brand colors or the dark-mode block change the token values, the whole page recolors correctly, because no component is holding a fixed color of its own.